**Q: If `memory_enabled` comes back false, does that mean people can't search their old Claude chats either?**

You can't conclude that from this field. In the Claude Compliance API, `GET /v1/compliance/organizations/{organization_id}/settings` returns the settings in force for an organization, and the boolean `memory_enabled` reports one thing: whether Claude remembers context from each member's own past chats. It matches the admin setting "Enable memory for your team". Searching past chats falls outside its scope, so the value, true or false, says nothing about chat search. Note also the word "own": the memory described here draws on the past chats of the individual member.